**Q: Is it true that Jason Tangen's Code with Claude talk was pitched on the idea that long-time subject experts will be the ones making the next AI products?**

Yes, that is how it was billed. The description of "What happens when domain experts can finally build", the Builder stage session by Jason Tangen of the University of Queensland, said the talk would cover "why the next wave of AI products will come from people who've spent decades understanding the problem." This is a prediction that the talk was advertised as arguing. The description paired it with a concrete case: a cognitive science professor, with 20 years of research in expertise, decision-making, and learning, who shipped three production tools in six months using Claude Code.